# Credentials for a `vertex` upstream, by where the gateway runs

The `vertex` provider connects a Claude apps gateway to Google Cloud's Agent Platform. What you write in its `auth` block in `gateway.yaml` depends on where the gateway is hosted.

**GKE with Workload Identity.** Bind a GCP service account to the gateway's Kubernetes service account (KSA), and annotate the KSA:

```yaml
iam.gke.io/gcp-service-account: claude-gateway@<proj>.iam.gserviceaccount.com
```

With that in place, `auth: {}` picks up the credentials.

**Cloud Run or GCE.** Set the service's service account to one that holds `roles/aiplatform.user`. Again, `auth: {}` is enough.

**Anywhere else, with a key file.** Mount a JSON key file as a secret and point to it:

```yaml
auth: { service_account_json: /secrets/sa.json }
```

The value is the file's path. The field does not take the key's contents, so the gateway's `${file:…}` secret expansion, which substitutes a file's contents, plays no part here.

**Anywhere else, with Workload Identity Federation.** Follow these steps:

1. Set up Workload Identity Federation.
2. Create a credential configuration file with `gcloud iam workload-identity-pools create-cred-config`.
3. Put that file on the gateway.
4. Set the `GOOGLE_APPLICATION_CREDENTIALS` environment variable to the file's path.
5. Use `auth: {}`.

One maintenance duty comes with federation. If you chose a token file as the credential source, refresh that file before its token expires.

Three of these four arrangements leave `auth` empty, which means Application Default Credentials. Only the key-file arrangement puts anything inside the braces.